**Q: On Amazon Bedrock I see OpenTelemetry spans from the Claude SDK in my app, but nothing from the API side. What setting am I missing?**

There's no setting to find, because Bedrock doesn't support API spans. Claude's OpenTelemetry tracing has two forms, both in beta. SDK spans are emitted in your application by the SDKs and work on the Claude API, Claude Platform on AWS, Bedrock, Google Cloud Vertex AI and Microsoft Foundry. API spans cover the Messages API and Managed Agents and go to destinations that you add, on the Claude API and Claude Platform on AWS only.

You add a destination through the Admin API or the Console. On Claude Platform on AWS, the routes are Amazon's gateway with SigV4 and IAM, or the Console.